**Q: Claude Desktop on Windows says `ProxyJump isn’t supported`. So jump hosts are simply impossible there?**

Not necessarily. That message tells you which SSH client is in use: Claude Desktop is connecting with its own built-in SSH client instead of Microsoft's OpenSSH client. On Windows, three messages, each with an alternate wording, share this cause:

* `ProxyJump isn’t supported`, or `<host> needs a jump host, which Claude can’t use here`
* `Kerberos isn’t supported`, or `<host> needs Kerberos, which Claude can’t use here`
* `Host key can’t be checked`, or `Claude can’t check <host>’s key here`

The fix is to get Desktop connecting through Microsoft's OpenSSH client. That requires a Desktop install that didn't come from the Microsoft Store, and `ssh -V` in PowerShell showing `OpenSSH_for_Windows_` 9.4 or later.